Halfway through a 30-second spot, an agency producer notices that the lead character's face has changed between shots and the narration no longer lines up with the edit. Each clip looks good alone. Anthropic's case study on Runway describes this as the problem Runway set out to solve, and names the missing piece as direction. A brand, agency or creator making a 30-second spot with AI worked across five or six tools: a language model for the script, an image model for keyframes, a video model for each shot, audio models for voice and music, and an editor to cut it together. Many handoffs between them were manual and lost context, so characters drifted, aspect ratios broke and voiceovers stopped matching the cut.